**What `getEnvelopes` returns**

`getEnvelopes`, a tool of the DocuSign MCP connector, returns a list of envelopes, according to `docusign-fetch.md`, the DocuSign reference file of the contract-review skill in Anthropic's Small Business plugin. The reference names five fields that come with the envelopes:

- `envelopeId`
- `emailSubject`
- `createdDateTime`
- `status`
- `recipients`

Of these, `envelopeId` is the value Claude later passes to `getEnvelope` to retrieve one envelope's full details.